Given a discovery URL such as the placeholder `https://login.example.com/.well-known/openid-configuration`, an administrator of Claude Desktop on 3P removes the `/.well-known/openid-configuration` part to get the value the app expects. Next comes a look at the discovery document itself, since a slash at the end of its `issuer` value calls for a slash at the end of the configured one. The result is entered as the `issuer` attribute of `bootstrapOidc`, the key for the bootstrap server's OpenID Connect sign-in.